**Q: We've told our coding agent to stay inside the project folder. I figured that contains the damage if something goes wrong. Does it?**

Anthropic's enterprise guide to securing coding agents (November 23, 2026) treats that as a weak control. For the question "Is blast radius bounded by the environment?", its example of a weak answer is "The agent is instructed not to leave the working directory." Blast radius means how far an incident's damage can reach, and bounding it limits the incident's severity and therefore its risk.

A good answer, per the guide, is kernel-level sandboxing that admins can require and set to fail closed, or an isolated VM for each session. It also includes egress allowlisting at the network layer, which restricts outbound traffic to approved destinations.